**Many edits, one reason**

A patch that alters both the system prompt and a tool description can be perfectly valid for one round of tuning a Claude-powered app, provided that both edits follow from the same theory about why eval cases fail. The trouble starts when the edits are unrelated: a gain cannot be credited to any of them, and a loss gives no clue about what to undo. Hill-climbing calls that mistake untracked bundling and avoids it with the rule "one idea per round."